The Deal Desk workshop, Anthropic's Claude Managed Agents sample of a multi-agent M&A research team, has four prerequisites. Participants need an Anthropic API key with the Managed Agents beta enabled, the `ant` CLI, bun and `jq`. On macOS the `ant` CLI is installed with Homebrew:

```bash
brew install anthropics/tap/ant
```